Claude Duet is covered, in beta, by the remote session endpoints of the Compliance API for Claude Enterprise, where its sessions have `product_surface` set to `claude_duet`. The transcripts are partial. Among the content left out are Claude's side of voice calls; memory, internal tools, and many other tools' inputs and results; helpline and election information banners; and Claude's earlier turns in a session moved from another product. That list is not exhaustive.